# Troubleshooting: an `AgentDefinition` field seems to have no effect

In the TypeScript Agent SDK, `AgentDefinition` configures a subagent in code. Several of its optional fields depend on the SDK version or on whether the agent runs as a subagent or as the main thread agent.

**`initialPrompt` was never sent.** That text is submitted automatically as the first user turn when the agent runs as the main thread agent. Confirm which role the agent had in the run you are inspecting.

**CLAUDE.md content is present despite `omitClaudeMd: true`.** Three causes are worth checking. The field is ignored for an agent running as the main thread agent. It requires SDK v0.3.271 or later. It also covers only the user, project and local CLAUDE.md files in the agent's initial context, so managed policy files load either way. The field is meant for agents whose Agent tool prompt carries everything they need.

**`autoCompactWindow` changed nothing.** This setting lowers the agent's auto-compact window when it runs as a subagent. The value is a token count that must be `100000` or higher, and SDK support starts at v0.3.296.

**`permissionMode` was not the mode in force.** The field names the permission mode for tool execution inside the agent, for example `"plan"` or `"acceptEdits"`. Setting it does not guarantee that it is used, since the subagent inheritance rules determine when it applies.

| Field | Condition |
| :- | :- |
| `initialPrompt` | Main thread agent |
| `omitClaudeMd` | Ignored as main thread agent; v0.3.271 or later |
| `autoCompactWindow` | Subagent; v0.3.296 or later |
| `permissionMode` | Subagent inheritance rules |